**`CLAUDECODE` and `CLAUDE_CODE_CHILD_SESSION` as gates for plugin hints**

`CLAUDECODE` and `CLAUDE_CODE_CHILD_SESSION` are environment variables that tell a CLI it is running under Claude Code. A CLI that recommends its official-marketplace plugin should write the `<claude-code-hint />` tag to stderr only when one of the two is set. The check keeps the tag from appearing when a person runs the CLI directly. Claude Code sets `CLAUDE_CODE_CHILD_SESSION` on v2.1.172 and later, while every version sets `CLAUDECODE`.